A sales assistant product stores two sets of CRM logins: one personal to each rep and one shared by the whole team. The developer wants the rep's own login used where it exists and the team's login otherwise, and was about to write selection logic for it.

Claude Managed Agents (beta) already has a rule for this. Credentials live in vaults, which are collections of third-party credentials, and a session accepts several vaults in `vault_ids`. When more than one vault contains a matching credential, the first vault with a match wins. Listing the personal vault first gives it priority. In Python:

```python
session = client.beta.sessions.create(
    agent=agent.id,
    environment_id=environment.id,
    vault_ids=[rep_vault.id, team_vault.id],
)
```

If both `rep_vault` and `team_vault` hold a credential for the CRM's `mcp_server_url`, the rep's credential is used. If only the team vault has one, it is the first match.